When a big document serves as the system prompt for `claude-opus-5-6` and will be sent repeatedly, a TypeScript program can make the later Claude API calls cheaper with one extra line in the request. The variable `largeDocumentText` holds the document, for example 50KB of context.

```typescript
import Anthropic from "@anthropic-ai/sdk";

const client = new Anthropic();

const response = await client.messages.create({
  model: "claude-opus-5-6",
  max_tokens: 16000,
  cache_control: { type: "ephemeral" },
  system: largeDocumentText, // e.g., 50KB of context
  messages: [{ role: "user", content: "Summarize the key points" }],
});
```

That extra line is the top-level `cache_control: { type: "ephemeral" }`, which turns on automatic prompt caching.